The follow-up request from a car-repair diagnostics agent contains only two cache markers, yet it is rejected with a 400. The developer counts again and still sees two.

The agent runs on message threads, a Claude Messages API beta (header `message-threads-2026-08-12` on every request) where continue requests omit `system` and `tools`. A request with `thread` can carry at most 4 `cache_control` breakpoints, and some are invisible in the request body. Breakpoints that the create request placed on `system` and `tools` count again on every continue request, and the top-level `cache_control` counts as one.

This agent's create request had two breakpoints in `system` and one in `tools`. The top-level one makes four, so the marker on a message block is the fifth and triggers `thread_unsupported_request`. Remove that marker, or start a new thread with fewer `system` and `tools` breakpoints. The rejected request used no tokens.